A developer who wants a finished report back from an agent, instead of a chat about the report, can hand the revision loop to the platform. On Claude Managed Agents (beta), the harness has the work produced, graded against criteria the developer supplied, and revised, repeating until the criteria are met, an interruption arrives, or `max_iterations` (the cap on iterations) is hit. The feature is called an outcome, and its criteria are called the rubric.